A platform engineer lets an automated agent run commands that call an API with a token. The calls must succeed, yet she doesn't want the commands to be able to read the token itself.

The `credentials` option of Anthropic Sandbox Runtime (srt) handles this. It covers environment variables (`credentials.envVars`) and files (`credentials.files`) whose real values the sandboxed command must not read, and each entry has a mode. With `mode: "deny"`, srt withholds the value. With `mode: "mask"`, a sentinel (a stand-in value) takes its place inside the sandbox, and srt's proxy substitutes the real value back on egress to the hosts in that entry's `injectHosts` list, which defaults to `network.allowedDomains`.

For her token she chooses `"mask"` and lists the API host in `injectHosts`. Masking requires `network.tlsTerminate` unless `credentials.allowPlaintextInject` opts out, and files are masked on Linux only.